`event_start` announces an upcoming event on a Claude Managed Agents stream that opted into live previews, giving that event's `type` and `id`:

```json
{"type": "event_start", "event": {"type": "agent.message", "id": "sevt_01abc..."}}
```

When the announced type is `agent.message`, `event_delta` events come next, each holding a fragment of the assistant's text:

```json
{"type": "event_delta", "event_id": "sevt_01abc...", "delta": {"type": "content_delta", "index": 0, "content": {"type": "text", "text": "Here is the summary"}}}
```

The fragment sits at `delta.content.text`, and `event_id` repeats the `id` that the announcement carried.